**Where to see image understanding with Claude through LlamaIndex**

A Python developer who already uses LlamaIndex and wants Claude to look at images may need to caption a file on disk, caption a picture hosted online, or pull structured data out of a screenshot. One Claude Cookbook example handles all three jobs with a single class, LlamaIndex's Anthropic MultiModal LLM abstraction, `AnthropicMultiModal`. Ravi Theja wrote that example, which came out on March 8, 2024, under the title "Multi-modal".